**Is there a way to skip all the tool-loop boilerplate?**

*Writing the while loop, checking stop reasons and handwriting a JSON schema for every function feels like writing my code twice. Do the Claude SDKs help, and is that only for TypeScript?*

Use the tool runner. It ships in beta in the Claude SDKs for seven languages: TypeScript, Python, Ruby, C#, Go, Java and PHP. You define each tool once, and the runner handles the whole cycle of tool use and tool results internally, meaning Claude's requests to call your functions and the outputs sent back to it. That removes the manual loop, the stop reason check and the pushing of results into the message list. Your part shrinks to describing the tool, sending the prompt and waiting for the result. Running the loop yourself remains an option.